**One request, three scopes: adapting a remote session query in cURL**

Start from a base command that lists a Claude Enterprise organization's cloud sessions through the Compliance API, beginning June 1, 2026.

```bash
curl --fail-with-body -sS -G \
  "https://api.anthropic.com/v1/compliance/apps/sessions/remote" \
  -H "x-api-key: $ANTHROPIC_COMPLIANCE_ACCESS_KEY" \
  -H "anthropic-version: 2026-10-21" \
  --data-urlencode "created_at.gte=2026-06-01T00:00:00Z" \
  --data-urlencode "limit=100"
```

It returns an object holding a `data` array of sessions, whose IDs look like `cse_01WpQrStUvXyZaBcDeFgHjK6`, and a `next_page` token.

**Scope 1: everything readable.** Run the command as written. Without `organization_ids[]`, it covers all claude.ai organizations that the Compliance Access Key can read.

**Scope 2: chosen organizations.** Add `organization_ids[]` values, up to 500 of them.

**Scope 3: chosen people.** Pass between 1 and 10 `user_ids[]` values instead, taken from List organization users. This scope loses a whole category. The filter compares against a session's owning user, so sessions owned by an agent, such as a Claude Tag session started by a Slack mention, are excluded whenever it is set. An export that must contain agent-owned sessions leaves `user_ids[]` off.

Two adjustments are independent of scope. To close the time window, add an upper bound with `created_at.lt` or `created_at.lte`; for an exclusive lower bound, use `created_at.gt`. All four range parameters expect RFC 3339 timestamps. To make fewer requests, raise `limit` from its default of 100 to at most 500.

Results arrive newest first by `created_at`, which is the default ordering (`order_by=created_at`). A `next_page` that is not `null` signals more results, and its value goes into the `page` parameter of the next request.